**Checking a growth assumption and comparing credit cycles**

An analyst who doubts a forecast can set it against what the borrower said, by asking Claude something like "is my 8% FY26 growth too rich? what did the borrower actually say about the pipeline in their Q4 narrative". A second common question concerns change since the previous review in leverage, coverage and working capital. That comparison is made by going back to the first conversation with Claude. Both are follow-up steps in the credit memo workflow that continues into Claude for Excel and Claude for Word.